Hard freeze, in the Model Context Protocol (MCP) release cycle defined by SEP-3398 (accepted on 2026-10-14), falls 1 month before a specification release. From that point, changes to the specification are restricted to emergencies. The milestone after it is the release itself, at 0 months, when three things are published: the specification, the release notes and the readiness guidance.